A developer at an architecture firm is writing a utility that fetches the stored files of one Zoom meeting, changes whether a file gets removed automatically, and shows an overview of all stored files. These are Zoom Meeting archiving endpoints, and their granular OAuth scopes (per-endpoint permission names) do not all come in the same forms.

According to the granular scopes reference in the partner-built Zoom plugin from Anthropic's knowledge-work-plugins repository, getting a meeting's archived files uses `archiving:read:archived_files` or `archiving:read:archived_files:admin`. Updating an archived file's auto-delete status uses `archiving:update:archived_file_auto_delete_status` or the same name with `:admin` appended.

The overview is the odd one. "List archived files" appears with no unsuffixed scope, only these two:

```
archiving:read:list_archived_files:admin
archiving:read:list_archived_files:master
```

She picks one of those for the overview screen.